A portfolio manager opens a month-end export and wants to know what moved, and whether the holdings lost value because prices fell or because tokens left. With the TRES Finance plugin for Claude Code, the tres-report-analyzer skill handles a Balance Trends report (BALANCE_TRENDS) by following its analysis playbook. Claude is told to run the same checks as for an Asset Balances report, then add several more on the raw_data tab. It lists the top 5 positive movers by Amount Change (T) or Fiat Value Change ($) and the top 5 by decline. It finds assets that went from positive to zero, meaning fully withdrawn or sold, and new assets where previous = 0 and current > 0. For her main question, the playbook has Claude compare Previous Fiat Value to the current value, isolating price change from quantity change.